**I thought Facebook Ads Optimizer - Automations.app could also write ad copy, including for Reels and Stories, and not just audit accounts. Is that so?**

That's right. Drafting is the job of the `facebook-ads-creative-copy` skill in this Claude marketplace plugin. The listing says it drafts evidence-based Facebook and Instagram ads, along with primary text, headlines, descriptions and briefs. It names four uses for the skill: Meta ads, Reels, Stories and creative iterations. So it applies to a first draft of an ad or a brief, and also to further iterations on creative.